**`claudeCode.useTerminal` and `claudeCode.preferredLocation`**

Two appearance settings of the Claude Code VS Code extension govern how and where Claude opens. `claudeCode.useTerminal`, which defaults to `false`, launches Claude in terminal mode instead of the chat panel when it is turned on. `claudeCode.preferredLocation` accepts `sidebar` or `panel`. Its default is `panel`, a value that means an editor tab.